Subtext, a session replay product for AI agents, is described as cost-effective in its Claude marketplace listing. The listing says that every session is captured without sampling, so that a critical user experience or bug report is never missed. Out of all those captured sessions, agents review the ones that matter most.